Claude Tag, which lets a team tag @Claude in Slack and assign it work, was used by many of the startups interviewed for the Claude Tag guide for startups (November 13, 2026) on small product improvements. The guide calls one kind "light and delight" features. The other kind is the removal of papercuts, minor annoyances whose fixes are quick to review but would otherwise not get prioritized. Eight startups were interviewed for the guide.